**Q: I'm writing typed code against the Claude API's beta Google-managed data controls. How is the customer-managed encryption key setting modeled, for reading and for writing?**

It uses two unions, each discriminated by a `type` field. The control itself is `BetaGoogleManagedCMEKControl`, and the shape for setting the `cmek` control is `BetaGoogleManagedCMEKControlParams`:

```
BetaGoogleManagedCMEKControl =
  BetaGoogleManagedCMEKDisabled or BetaGoogleManagedCMEKEnabled

BetaGoogleManagedCMEKControlParams =
  BetaGoogleManagedCMEKDisabledParams or BetaGoogleManagedCMEKEnabledParams
```

CMEK stands for customer-managed encryption key. Code that reads the control branches on `type` to tell the disabled variant from the enabled one, and code that sets it supplies one of the two params variants. These types are part of the user profile data controls for Claude on Google Cloud's Agent Platform.